`unmapped_subject`, `organization_not_in_config` and `service_not_allowed` are rejection reasons that the Claude Tag gateway sample writes to its authorization log for tokens that verified. `unmapped_subject` comes with the verified subject and means no entry matches the agent. `organization_not_in_config` also includes the verified subject, and it means the control subject and `organization_principals` entries name other organizations. `service_not_allowed` carries the subject, principal and service. That line follows the request's accepted line, because the token and mapping passed before the service check failed.